A brewery's inventory-forecast developer does admin work on the company's Claude Console organization about twice a year. After this round she ran `ant profile activate default` and assumed that the admin access was gone from her laptop.

Switching profiles in the `ant` CLI changes only which profile, or named sign-in, is active. The one she used with the `org:admin` scope, which can make changes across the organization, still has its credential on disk. Since she won't need that credential for her next admin session, she logs out of the profile by name:

```bash
ant auth logout --profile admin
```

The command revokes that profile's tokens on the server and deletes its credential. If she had signed in under a different name, she would pass that name. It differs from `ant auth logout --all`, which removes every profile and credential and suits someone with no other profile to return to.